Setting up a brand lift study, or creating, updating, and monitoring Activate media buys, is possible through conversational prompts in Claude for someone whose PubMatic account is of the Buyer or Activate Advertiser type. The same account type also gets advertiser fee transparency. In the Claude marketplace, these functions are listed as "Campaign and media-buy management" and "Fee transparency," two key capabilities of the PubMatic MCP connector, where MCP stands for Model Context Protocol.